**Q: I expected tool results in Programmatic Tool Calling code to be ready-made Python dicts. Does Claude read fields off them directly?**

In the Claude Cookbook example (November 24, 2025), there was a parsing step first. Programmatic Tool Calling (PTC) is the Claude API feature that lets Claude's code call tools in the code execution environment. The Python that claude-sonnet-4-6 wrote imported `json` and passed each result of the mock `get_custom_budget` tool through `json.loads` before reading a field:

```python
for i, emp_id in enumerate(exceeded_ids):
    budget_info = json.loads(budget_results[i])
    actual_budget = budget_info['travel_budget']
```

In this snippet, `exceeded_ids` lists the three employees over the standard budget, `budget_results` holds their tool results, and `travel_budget` is read from the parsed `budget_info`.